Claude Managed Agents (beta) is not eligible for Zero Data Retention (ZDR). There is one exception: self-hosted Managed Agents under Legacy ZDR. Sessions in Managed Agents are stateful resources, and the transcript of a session persists until you delete it, so removing a transcript is an action that you take yourself.